A biostatistician sees two response figures for rival drugs placed side by side and asks whether they came from comparable patients, or from a trial that tested the drugs directly against each other.

The asset-comps skill in Anthropic's anthropics/life-sciences repository keeps that context with each number in `findings.json`, its Phase 2 research file. A competitor's efficacy entry includes these fields:

```json
"primary_endpoint": "[endpoint]",
"population": "[population and line of therapy]",
"comparator": "[comparator]",
"result": "[specific numbers with CI if available]",
"trial": "[NCT# or trial name]",
"head_to_head": "[true/false]",
```

He checks `population`, `comparator` and `head_to_head` before comparing any `result`, which carries a confidence interval (CI) if one is available. The `safety` object is built similarly. It records the trial or label, population, comparator, key adverse events with their incidence, and black box status:

```json
"key_aes": [{"ae": "[name]", "incidence": "[X%]"}],
"black_box": "[true/false/none]",
```